**How will I know if my company claims my personal Claude account, and how long do I get to decide?**

You'll be told in two ways: by email and by an in-product notification inside Claude. Both come when your organization's Claude Enterprise admin starts a domain claim, the process that closes personal Claude accounts (Free, Pro, Max, or Ultra) tied to the company's email domain. The notice says that your account has been claimed and gives a deadline for choosing what happens to your data.

That deadline is at least 30 days away, counted from the date the admin initiates the claim. The count doesn't start when you first read the message, so check the date that you were given and sign in to choose before it passes.